With an API key in `$ANTHROPIC_API_KEY` and a destination ID in `$DESTINATION_ID`, a shell user can read the configuration, state and latest delivery results of an OpenTelemetry destination straight from the Claude API:

```bash
curl https://api.anthropic.com/v1/organizations/telemetry_destinations/$DESTINATION_ID \
    -H 'anthropic-version: 2026-10-21' \
    -H "Authorization: Bearer $ANTHROPIC_API_KEY"
```

The key goes in the `Authorization` header after the word `Bearer`. This GET request is the beta endpoint Retrieve a Telemetry Destination.